`response.usage.output_tokens` in a Claude API response counts the full thinking plus the final answer when Claude Sonnet 5.5 uses extended thinking. This holds even with `"display": "summarized"`, where the thinking text returned is only a summary. The summary's length therefore says nothing reliable about how many thinking tokens were used. One Claude Cookbook run at effort `"xhigh"` reported 1595 output tokens alongside a 457-character summary. In Python, with `response` returned by `client.messages.create`:

```python
print(f"Output tokens (from usage, thinking + answer): {response.usage.output_tokens}")
```